**Gmail and Calendar alongside the CRM of record**

Gmail and Calendar remain necessary for any skill in Anthropic's Small Business plugin that needs email context or open time slots. The plugin's shared CRM-of-record reference says this holds regardless of which CRM is behind the skill. The CRM of record is the one CRM a business has connected for skills to read, and it may be HubSpot, Monday.com, Salesforce or Zoho CRM. None of those choices removes the need for the two connectors in such a skill.